A device-support technician has a helper agent that reads a huge log and sends back a few sentences, and she is unsure whether to pull it into the main assistant. The support-desk example in anthropics/single-agent-loop-kit has a diagnostics subagent like this. The audit of 2026-10-08 gave it the verdict "as-tool", so the worklist has it called as a tool with a structured result.

The reason was volume. Diagnostics reads about 31k tokens per call (trace median 31,164), from a 900-line log where about 7 lines matter, and returns a five-sentence answer from one brief. Confidence was only medium. The plan leaves an open question: if `fetch_device_logs` could return only ERR/WARN lines or search the log, diagnostics might be a `fold` with a better tool instead.